Teams that want to call Claude models using Azure-native endpoints and Azure-native authentication can do so through Claude in Microsoft Foundry. No SDK is mandatory, since plain HTTP requests work, although Anthropic's client SDKs support Foundry too. A workload that depends on the 1M-token context window can also take this route, because that window is among the features offered when Claude is accessed through Foundry.